The Gainsight (Staircase AI) plugin, listed in the Claude marketplace, supplies Claude with customer intelligence from Gainsight's Staircase AI. Its listing names four things that this intelligence includes: customer sentiment, risk, engagement and insights. The listing also states the aim of bringing them in, which is that "every answer, insight, and recommendation is grounded in real customer context."